**Skill chaining: habit to contract**

Skill chaining in Claude Code, where one skill calls another at its end, is described by Delba de Oliveira as turning a habit into a contract. In her July 22, 2026 article on verification loops, the habit is "I always run /verify after /simplify" and the contract is "/simplify always runs /verify when it finishes". Here /simplify cleans up the diff and /verify confirms end-to-end behavior.